Before wiring up a live agent, a developer at a university climate lab wants a realistic test fixture for a dialog that shows researchers each shell command awaiting their OK.

In Claude Managed Agents (beta), putting `bash` under the `always_ask` permission policy makes each call wait for approval. The paused call arrives on the session's event stream as an `agent.tool_use` event:

```json
{
  "type": "agent.tool_use",
  "id": "sevt_01def...",
  "name": "bash",
  "input": {
    "command": "pip install -r requirements.txt"
  },
  "evaluated_permission": "ask",
  "evaluation": {
    "type": "always_ask"
  },
  "processed_at": "2026-03-25T14:01:45Z"
}
```

The dialog can display `name` and the command inside `input`, along with the `processed_at` timestamp. The value `"ask"` in `evaluated_permission` marks the call as waiting, and `evaluation` shows that `always_ask` was the policy responsible. The lab's code keeps `id`, because the `user.tool_confirmation` event that allows or denies the command passes it as `tool_use_id`.